**`fileSuggestion` and `CLAUDE_CODE_SHELL`**

`fileSuggestion` is a Claude Code setting for custom `@` file search commands, and `CLAUDE_CODE_SHELL` is an environment variable that overrides Claude Code's automatic shell detection. Both were added in version 2.0.65. Anthropic's changelog describes the variable as useful when the login shell differs from the actual working shell.